**`fill_form` and the confirmation step**

`fill_form` is the `interact` action that writes values into a PDF form in the AI-assisted approach of `/pdf-viewer:fill-form`, from Anthropic's PDF Viewer plugin. It takes a list of name and value pairs:

```
fields: [{name, value}, ...]
```

After the call, the command has Claude run `interact` → `get_screenshot` on each filled page. Claude then shows the result to the user and asks them to confirm it or edit it.